**Q: My chat panel renders after the session is already going. Am I right that the Zoom Video SDK for Web can give me the session's chat history so I can fill the panel?**

You are right. The chat client, obtained with `client.getChatClient()`, has a `getHistory()` method that returns the chat history for the current session. Each message in the result exposes `sender.name` and `message`, the text. The chat guide in the partner-built Zoom plugin for Claude prints the history like this:

```javascript
const history = chatClient.getHistory();

history.forEach(msg => {
  console.log(`${msg.sender.name}: ${msg.message}`);
});
```

The guide's example `ChatManager` class makes the same call during `init()`, storing the result as its message list and then rendering it.